A basic request to the Compliance API Activity Feed, Anthropic's endpoint for organization activity records, sends a key in `x-api-key` and a version in `anthropic-version`. This curl call returns the newest activity:

```bash
curl --fail-with-body -sS \
  "https://api.anthropic.com/v1/compliance/activities?limit=1" \
  -H "x-api-key: $ANTHROPIC_COMPLIANCE_ACCESS_KEY" \
  -H "anthropic-version: 2026-10-21"
```

The call differs on Claude Models on Google Cloud (Anthropic managed) and on Claude Platform on AWS. There, the platform's base URL and credentials take the place of a key.